**Q: Does the per-message effort feature on the Claude API come with any design work on my side, or do I just switch it on?**

There is one decision to design: which user turns count as hard. Per-message effort raises effort only for the turns that need it and keeps the cached prefix, but something has to identify those turns. Where your application already knows the task type, use that. A "debug this" button versus a "rename this" button is an example of such a signal. Where it doesn't know, a classifier can label the turns, and its costs belong in your measurement. Its own wait adds to the turn, and its mistakes count: a hard turn can run at low effort, or a routine turn at high effort.